The **Workspace geo** field in the Claude Console sets where a workspace stores data at rest and where endpoint processing occurs. It is part of the form for creating a new workspace. Open `platform.claude.com/settings/workspaces` and click **Create workspace**, which loads `platform.claude.com/settings/workspaces/new`. Type a name for the workspace, confirm the value shown in **Workspace geo**, and click **Create workspace** to finish. The value can't be changed after creation, and `"us"` is currently the only option.